The setting `inference.attribution`, and likewise `CMA_INFERENCE__ATTRIBUTION`, blocks server startup in self-hosted Claude Managed Agents releases after 0.15.0. A deployment upgrading from 0.15.0 or earlier that has either one needs to delete it. In those later releases, each model call to the Claude API includes the session ID, the agent ID, and the environment ID.